**A colleague told me citations from the Claude for Legal plugins are unverified unless you hook up a research tool. Is she right, and which tools count?**

She is right. The README for anthropics/claude-for-legal states that citations are unverified without a research tool, and it advises connecting one at the start because everything else is better with one.

The plugins' citation guardrails look for four research tools: CourtListener, Trellis, Descrybe and Solve Intelligence. Even with a tool connected, every output from these plugins is a draft for attorney review, and a lawyer still verifies it.